The Adspirer Ads & Performance Marketing Agent, a Claude marketplace plugin, reports ad metrics side by side across channels, according to its listing. The metrics are blended ROAS (return on ad spend), CPA (cost per acquisition), CPC (cost per click), CTR (click-through rate), conversion rate, impression share, ACoS (advertising cost of sales) and TACoS (total advertising cost of sales). Google Analytics (GA4), Search Console and Tag Manager are read alongside the ad platforms.